# Worked example: a week with skills on a Claude Enterprise plan

Dana works at a company on a Claude Enterprise plan and wants to use skills, the directories of instructions, scripts, and resources that Claude loads for specific tasks.

**Monday.** Dana can't find skills in claude.ai. On Team and Enterprise plans, two settings must be on for the organization: **Cloud code execution and file creation** and the switch for plugins and skills. She asks an Owner to turn on both under **Policy** in **Organization settings**. Dana also has custom roles, so on Enterprise at least one of them must include **Code execution and file creation**. One of hers does.

**Tuesday.** A notice in claude.ai tells Dana that a skill a colleague shared with her arrived turned on, which can happen on Enterprise plans. She doesn't want Claude to use it yet, so she opens the skill and turns off the switch at the top of its page. Had there been no switch, she would have turned it off from its menu.

**Wednesday.** Another skill she wants to stop using came inside a plugin. Such skills turn on and off together with their plugin, so she goes to claude.ai/customize/plugins/yours and manages it from the plugin's page.

**Friday.** Dana opens a skill from her own list and sees **Adoption** and **Activity** figures, which show how much her organization has used it. A **You** figure reports her own runs. These figures can appear on Team and Enterprise plans, and **You** can appear when the skill is opened from one's own list.